**Status of streaming refusals on the Claude API and Claude Platform on AWS**

*We're documenting which of our dependencies are still in beta. We call the Claude API directly and also use Claude Platform on AWS. Where do mid-stream safety stops stand, and are they limited to certain models?*

The feature is called streaming refusals: safety classifiers stop a response while it streams because of a possible policy violation. Its status is the same on the Claude API and on Claude Platform on AWS, and it depends on which API you call.

| API | Status | Models |
| --- | --- | --- |
| Messages API | Available | All models |
| Managed Agents | Beta | All models |

Only the Managed Agents side belongs on your beta list. Neither API restricts streaming refusals to particular models, and both have them always on.